**I just installed Claude Code and keep seeing people mention things like /model. What are these, and how do I find out which ones exist?**

Those are Claude Code commands, which control Claude Code from inside a running session. They are a quick way to switch models, manage permissions, clear context, run a workflow and more. To browse them, type `/` and Claude Code shows a menu of the commands available to you. Adding letters after the slash filters the list, so `/mo` narrows it toward entries such as `/model`. The menu isn't quite exhaustive: Claude Code hides a few commands from it until you type their full name, so a command missing from the list may still exist.